**Briefing: Claude Desktop gains a second release channel**

Anthropic's Claude changelog entry of November 17, 2026, titled "Latest release channel in Claude Desktop," announced that people using the Claude desktop app can now choose which stream of builds the app follows. That choice is called the release channel, and the new option is named Latest. The other channel is named Stable.

According to Anthropic, Latest ships builds more frequently, so fixes and improvements reach Latest users sooner than they reach users on Stable. The same entry attaches a caution: "These builds can be less reliable." Latest therefore offers earlier changes in exchange for some possible loss of reliability.

The announcement does not move anyone automatically. Stable stays the default channel, and Latest is opt-in. A person who installs Claude Desktop and never touches the release channel remains on Stable and does not receive Latest builds.

Availability covers both Claude for Mac and Claude for Windows, with two exceptions. Copies of the app installed from the Microsoft Store cannot use Latest. Computers on which IT has set a Claude policy are also excluded. A Windows user whose copy did not come from the Microsoft Store, on a machine with no IT-set Claude policy, is eligible, as is a Mac user whose computer has no such policy.